**Links load fine in my user messages on self-hosted Claude Managed Agents, so a worker can hand back a PDF by link too, right?**

No, the two cases follow different rules. A `url` source in a user message loads when your server calls the Claude API with no model gateway, which is the behavior you're seeing. A worker's tool result is stricter: workers can't return images or documents by URL. If the tool result contains a `url` source, your server responds with a `400` error. Check your worker code for any tool result that references an image or a document by link, and remove the `url` source from it.